The asset-comps skill in Anthropic's anthropics/life-sciences repository sets this stopping condition for its enumeration phase: "Search until saturation, within the budget in SKILL.md." Enumeration therefore ends in one of two ways. Either additional searches stop yielding new competitors for the drug being analyzed, which is saturation, or the phase has used up its share of the budget. In the budget case, Claude is told to note in `anomaly_flags` which search strategies were not tried.